**Q: How do I test that agent pods can't reach the internet? Claude Agent SDK hosting cookbook, Kubernetes tier.**

Look up an agent pod by its `role=agent` label in the `claude-agent` namespace, then try an outbound connection from inside it with `kubectl exec`:

```bash
AGENT_POD=$(kubectl -n claude-agent get pods -l role=agent \
  -o jsonpath='{.items[0].metadata.name}')

kubectl -n claude-agent exec "$AGENT_POD" -- python3 -c \
  "import socket; socket.setdefaulttimeout(5); socket.create_connection(('example.com',443)); print('REACHED — policy NOT enforcing')"
```

The command sets a 5-second default timeout and attempts to connect to `example.com` on port 443, and it should fail. The cookbook uses Python's `socket` module because the agent image is slim and has no curl. Seeing the `REACHED` message printed means the NetworkPolicy isn't being enforced.